When a component or the whole app is torn down in a Zoom Meeting SDK Web integration, its listeners and subscriptions should be removed, and leaving the meeting should go together with a clean release of SDK resources. Ahead of release updates, the quarterly version enforcement windows need another look. The partner-built Zoom plugin for Claude groups these tasks in its Meeting SDK Web preflight runbook under the heading "Confirm Cleanup + Upgrade Posture".